**Q: When my MCP client POSTs a request over Streamable HTTP, will I get plain JSON back or a stream? I'd like to hardcode one.**

Don't hardcode either. In the Model Context Protocol (MCP) Streamable HTTP transport, protocol revision 2026-07-28, every client request travels as its own HTTP POST to the server's single MCP endpoint, and the server decides request by request how to answer. One reply might be `200 OK` with `application/json` and a single JSON-RPC response object. The next might be a Server-Sent Events (SSE) stream scoped to that one request. Two `tools/call` POSTs to the same server can therefore come back in different forms. Your client must support both, and it must list `application/json` and `text/event-stream` in its `Accept` header.